**Headers of `POST /v1/vaults`**

The Create a Vault endpoint, `POST /v1/vaults`, belongs to the Managed Agents beta of the Claude API and creates a store of credentials for agents to use during sessions. It lists three headers, all marked optional:

- `anthropic-version`, a string
- `anthropic-beta`, an array of AnthropicBeta values
- `anthropic-workspace-id`, a string

Of the three, `anthropic-beta` is the only one typed as an array.